If you want an AKS pod to authenticate to the Claude API without first obtaining a Microsoft Entra token, an alternative path exists. Register the OIDC issuer of the Azure Kubernetes Service cluster with Anthropic, in place of the Entra tenant. No Entra exchange happens on this path. The credential that the pod sends to Anthropic for Workload Identity Federation is the service account token that Kubernetes projects into it.